**Which key and scope for List Plugins?**

For `GET /v1/organizations/plugins` in the Claude API, which Claude Enterprise organizations use to list their Plugins, there are two kinds of accepted credential:

- An Admin API key with the `read:plugins` scope or the `read:org_audit` scope.
- A Compliance Access Key with the `read:compliance_org_data` scope.

The second option comes with a condition: `read:compliance_org_data` is accepted only while the Compliance API is enabled. If it isn't enabled, a Compliance Access Key won't get you the list, and you'll need an Admin API key holding `read:plugins` or `read:org_audit` instead.